A translation service wants to see which models each of its Claude projects relies on. The developer asks for two weeks of hourly figures split by project and model, and gets a `400` error.

The request breaks two limits of project reporting in the Usage and Cost Analytics API (beta, header `analytics-usage-cost-2026-08-24`). Grouping by project or project tag is more restricted when `group_by[]` has one or more other dimensions, meaning anything except `claude_project_id`, project tags, `cost_type` and `token_type`. `model` is one of them.

In that case, `time_bucket_width` must be `1d` or not set, because `1h` and `1m` aren't supported. The range can be at most 3 days, with up to 5 project tags in the grouping.

```
group_by[]=claude_project_id
group_by[]=model
time_bucket_width=1d
```

The request also needs `ending_at`. Covering two weeks means sending several requests of 3 days or less.